Listing resources with the Anthropic Go SDK (anthropic-sdk-go) does not produce one uniform result type, so code that declares the type has to match the resource. Files and skills, listed with `client.Files.List` and `client.Skills.List`, come back as `*pagination.PageCursor[...]`. Message batches and models, listed with `client.Messages.Batches.List` and `client.Models.List`, come back as `*pagination.Page[...]`.

```go
// fileParams is an anthropic.FileListParams
var files *pagination.PageCursor[anthropic.FileMetadata]
files, err = client.Files.List(ctx, fileParams)

// modelParams is an anthropic.ModelListParams
var models *pagination.Page[anthropic.ModelInfo]
models, err = client.Models.List(ctx, modelParams)
```